**What lets a whole organization use one shared @Claude? And can I get it on any plan?**

The feature is Claude Tag, one of the Claude Code integrations. It runs `@Claude` as your organization's shared identity, and the access that identity has is configured by an admin. Its purpose is shared team access, where the members of an organization work with the same `@Claude`. It is limited by plan: Claude Tag is available on Team and Enterprise plans, so your organization needs one of those two in order to use it.